**`organization` mode for Claude Code managed settings**

`organization` is one of two modes in which an organization can serve Claude Code managed settings, the other being `rbac_groups`. In `organization` mode, every member receives the organization settings, and those settings are set in claude.ai. The Claude API endpoint `GET /v1/organizations/claude_code/managed_settings/configuration` shows this mode as `"mode": {"type": "organization"}`. That endpoint belongs to the Claude Code Managed Settings API, a beta available to Claude Enterprise organizations only.